The chief executive of a manufacturing company had bought AI licenses for everyone and then asked what else leadership should be deciding. Anthropic's article "Building AI agents for the enterprise," published April 30, 2026, gives its view in one sentence: "The companies getting the biggest returns from AI are being deliberate about how they teach it to employees, where they apply it, and what they build next." In Anthropic's account, the top returns go with deliberate choices in those three areas. He turned them into agenda items for his leadership team: how employees would be taught to use AI, which parts of the business it would be applied to, and what the company would build afterward.